While reviewing costs, Elena, an Owner of her company's Claude organization, assumed that every private Slack message to Claude is charged to the sender's own seat. Then she learned that a new hire had messaged Claude one-to-one without ever linking a Claude account, and she wondered who pays.

In Claude Tag, which brings Claude to Slack on Team and Enterprise plans, the answer depends on whether the member has connected an account. A one-to-one DM from someone who hasn't connected a Claude account can bill to the organization, drawing from the usage balance that an Owner funds. That arrangement holds only for a limited time. A one-to-one DM from a member who has connected an account works differently: it runs on that account and bills to that person's seat, outside the organization's spend limit.